**When I filter user activity by project, could one day's work land in both the chat block and the unified block? I'm worried about double counting.**

With the project filter on Claude Enterprise Analytics API user activity, each day's project activity is counted in one place only. The deciding question is whether the user sent a chat message that day in Chat and Cowork unified, the experience that brings Cowork's features into claude.ai chat.

- If they did, all of their project activity for the day is counted in `chat_cowork_unified_metrics.chat`.
- If they did not, it is counted in `chat_metrics`.

The rule applies day by day, so a multi-day view of one user needs to read both locations. The filter takes classic project IDs only, and an ID starting with `chan_` returns a 400 error.